**Why can't Claude's code see the CSV in my project folder?**

I enabled code execution in my Messages API request and told Claude the path to a CSV sitting right next to my script. I thought the Python ran where my program runs, so the path should just work, right?

**Answer:** No, the Python doesn't run on your machine. With code execution, Claude's code runs in a container on Anthropic's side, and that container doesn't have files that are still on your computer. A file has to be put into the container before Claude's code can open it. Upload the CSV with the Files API, which gives you back a file ID, and then include that ID in your message in a `container_upload` block.